**Worked Example: Looking for Wasted Spend with Windsor.ai for Paid Media**

Suppose a marketer runs Google Ads and Meta Ads and has added the Windsor.ai for Paid Media plugin to Claude. This hypothetical review uses reports and changes from the plugin's marketplace listing.

The marketer starts wide and asks for spend, clicks and conversions by platform. The same figures can then be broken down by campaign, ad set and ad. CPA (cost per acquisition) and ROAS (return on ad spend) are included where they are reported.

Next comes Google Ads. For this platform, and for Microsoft Ads, the plugin reports search terms, keywords, impression share and Quality Score. The marketer asks which search terms waste spend and has them added as negative keywords, meaning terms to exclude. The listing names this as one of the things people use the plugin for.

One Google Ads campaign is limited by budget, so the marketer asks why. Seeing the reason for that limit, or for an ad not running, is another listed use. If settings need adjusting, the plugin can set the budget, bidding strategy, target CPA and ROAS, max CPC (cost per click), locations, languages and ad schedules. Claude asks for confirmation of each change.

The review ends with Meta Ads, where results come by age, gender, country and placement, along with creative and lead metrics. Here the marketer looks at frequency, the signal from which the listing says people spot tired creatives.